**Worked example: a debugging session after upgrading the Zoom Meeting SDK on iOS**

Suppose a developer upgrades the Zoom Meeting SDK in an iOS app and meets several faults in one session. The developer works from the iOS troubleshooting guide in the Zoom plugin, part of Anthropic's `knowledge-work-plugins` repository.

*Because the trouble followed an upgrade,* the developer starts with the guide's advice on regressions. The app has custom UI extensions, and these get re-tested ahead of everything else, since the guide names them as usually the most prone to drift. The developer also compares the new version's protocol and category signatures with those of the prior version.

*Starting a meeting as host then returns a generic error.* Following the guide, the developer validates the signature's expiry and its role, and confirms that the meeting number and passcode are mapped correctly. Since this is the host flow, the developer also confirms that it has a valid `ZAK`.

*The meeting starts, but callbacks are late or absent.* Delegates are the objects registered to receive those callbacks, and the guide says registration belongs before the join/start call, so the developer checks that ordering. The next check is whether a lifecycle transition is deallocating a coordinator or service object, which the guide says to rule out.

*Finally, audio misbehaves when the app returns from the background.* The guide's remedy has two parts. The developer makes sure that audio route changes are handled explicitly, and that the app re-syncs the meeting's media state both after a background return and after an interruption.